**What do you actually build in the Code with Claude session "Ship your first Managed Agent"?**

You build an incident-investigator agent, and the aim is to ship it in working order. "Ship your first Managed Agent" is a session at Code with Claude, and its project runs on Managed Agents, Anthropic's platform for agents. The session's description puts the goal this way: "Build and ship a working incident-investigator agent on Anthropic's Managed Agents platform." Participants write the agent themselves, and the session says they leave with it running.